**My Zoom Windows SDK app needs to handle video frames in its main loop and quit on my own flag. Can I do that and still get SDK callbacks?**

You can, with the hybrid approach that the Zoom plugin's Windows message loop guide presents as its own solution. It pairs non-blocking `PeekMessage` processing with custom exit conditions, both in the authentication wait (`while (!g_authenticated && !g_exit)`) and in the main loop. The main loop sets `g_exit = true` on `WM_QUIT`, does other work such as `ProcessVideoFrames()`, and sleeps 100 milliseconds per iteration:

```cpp
while (!g_exit) {
    MSG msg;
    while (PeekMessage(&msg, NULL, 0, 0, PM_REMOVE)) {
        if (msg.message == WM_QUIT) {
            g_exit = true;
            break;
        }
        TranslateMessage(&msg);
        DispatchMessage(&msg);
    }
    ProcessVideoFrames();
    std::this_thread::sleep_for(std::chrono::milliseconds(100));
}
```